AirOps built an org-wide skill for Claude that encompasses its full visual and web design system. Skills are folders with instructions, scripts and resources that make Claude a specialist at specific tasks. With this one, any AirOps team member can generate on-brand assets, slide decks and one-pagers without filing a design ticket. Alongside it, the AirOps MCP connector gives every employee direct access to brand voice and visual guidelines, product knowledge and knowledge base content during creation.